Why a streamed Claude API message ended, and how many output tokens it used, can both be read from one Server-Sent Event when working over raw HTTP:

```
{"type":"message_delta","delta":{"stop_reason":"end_turn"},"usage":{"output_tokens":12}}
```

The reason is found one level down, at `delta.stop_reason`. The token count is outside `delta`, under the top-level `usage` key as `output_tokens`. The event that delivers both values is named `message_delta`.